**Q: Okay, so Claude has written its answer on AWS Bedrock. I figured AWS would push it straight to my user's screen, but a teammate says we have one more step to build. Who's right?**

Your teammate is right. In a typical chat application using Claude with AWS Bedrock (Amazon Bedrock), Bedrock sends its reply to your application's server, the component that made the request through the Bedrock client. That reply is an assistant message, meaning the message that contains the model's generated text. Your server then forwards the response to the user's browser, where it shows up in the chat interface. That forwarding from server to browser is the final step of the request flow.